**Q: When chat and Cowork are merged for a member, can I still tell whether a skill ran in a conversation or in a Cowork session?**

Yes. The merged mode is Chat and Cowork unified, which puts Cowork's features inside claude.ai chat. In the beta Analytics API, `BetaAnalyticsSkillChatCoworkUnifiedMetrics` records a skill's use in that mode on one day, in two parts: `chat` holds its use in chat conversations, and `sessions` holds its use in Cowork sessions.

Two related objects describe each side. `BetaAnalyticsSkillChatCoworkUnifiedChatMetrics` covers a skill's use in chat conversations, and `BetaAnalyticsSkillChatCoworkUnifiedSessionsMetrics` covers its use in Cowork sessions. Both count use recorded while members had Chat and Cowork unified turned on.